A desktop photo-cataloging program draws its interface with a native toolkit, so there is no HTML or CSS to paste. Its developer, who wants a "Link your Claude identity" button, was about to crop the logo out of a screenshot.

For a Claude button built without HTML, such as in a desktop or mobile app, Anthropic provides the logo as the file `claude-logo.svg`, an SVG with viewBox `0 0 24 24` and fill `#D97757`. The native button takes the same colors and sizes as the HTML one: by default 14-pixel text, a 40-pixel height, a 20 by 20 pixel logo and a 10-pixel gap. If its size changes, the sizes scale together with the font size, except the 1-pixel border and the focus outline. Hide the logo from screen readers.

The button belongs to Claude Platform OAuth, a Beta Service that can change and might not suit production use.